A platform engineer at an online retailer has a wish list for Claude Code: start people on one model, limit what they can switch to, keep a new release out for now, and fix which version "Sonnet" means. No single setting covers it, so he combines several.

- `model` sets the initial selection when a session starts.
- `availableModels` restricts which named models users can switch to.
- `enforceAvailableModels` extends that allowlist to the Default option.
- `deniedModels` and `availableModelsMatch` block specific versions that an `availableModels` entry would otherwise permit. Both belong in managed settings and require Claude Code v2.1.283 or later.
- `ANTHROPIC_DEFAULT_SONNET_MODEL`, `ANTHROPIC_DEFAULT_OPUS_MODEL`, `ANTHROPIC_DEFAULT_HAIKU_MODEL` and `ANTHROPIC_DEFAULT_FABLE_MODEL` control what the `sonnet`, `opus`, `haiku` and `fable` aliases resolve to.

He needs the combination because `model` alone enforces nothing: a user can still open `/model` and choose Default.